A resumption token is the value that Resumable Messages, a Messages API beta on select Claude models, return when a long turn pauses. The client sends it back so that Claude continues from where it stopped. The token is opaque, so holding it gives no way to read the output inside. To display text from a block that was cut off, unless the stop is a `refusal`, read `incomplete_content` or the block's stream events.